A sailing school has an assistant named "Knot Tutor". The instructors ask for clearer step-by-step wording and a way to look up rope types. The front office, separately, wants something that chases unpaid course fees. The developer wonders whether to bolt everything onto the existing assistant.

In Claude Managed Agents, the choice lies between updating an agent (the persisted configuration of model, system prompt and tools) and creating another. A better prompt or an extra tool for conceptually the same agent is an update, `POST /v1/agents/{id}`, which adds a version to its history. A different persona or purpose calls for a new agent through `POST /v1/agents`.

The rule of thumb is the `name` field: if the result would carry the same `name`, update. The improved tutor is still "Knot Tutor". A fee chaser would be called something else, so it becomes its own agent.